**Gateway connections in Claude Tag federated agent access**

A gateway is the alternative to an authorization server in Claude Tag federated agent access. With a gateway, the organization's own service verifies Claude's short-lived identity token on every request. An authorization server connection works differently: Claude presents the identity token to an OAuth 2.0 server that the organization runs, receives an access token in return, and calls the APIs with that access token. The authorization server option fits an organization that already runs a server issuing tokens for its APIs.